Two abbreviations, RPM and TPM, turn up in a handover note for a car dealership's listing writer, and the junior developer who inherits the project guesses that they are two names for the same speed cap. He throttles only the number of calls.

They are separate measures in Claude API rate limits. RPM stands for requests per minute, the number of calls made. TPM stands for tokens per minute, and tokens are the units in which message content is counted. Each usage tier, the level that an organization is placed on automatically, sets a maximum for both.

His throttle needs to respect both numbers. Many short listings press on RPM, while a few calls that carry long vehicle histories press on TPM. He can read both maximums at `https://platform.claude.com/spending/rate-limits`, and he can count a message's tokens before sending it with the Token Counting API (`POST /v1/messages/count_tokens`).